**Troubleshooting: A Skill Backup Job Cannot Download Versions on Microsoft Foundry**

*Situation.* A nightly job archives the contents of your custom Agent Skills, the packaged instructions and scripts that extend Claude. After you point the job at Microsoft Foundry, the download step stops working, although Messages API requests that use the Skills still succeed. The step calls:

```
GET /v1/skills/{skill_id}/versions/{version}/content
```

*Cause.* This is the skill version download endpoint, and Foundry does not support it. The gap concerns that endpoint, not the feature as a whole: on Foundry, Agent Skills work through the Messages API with all models.

*Related check.* If Skills do not work for you on Foundry at all, look at how the deployment is hosted. Support is limited to deployments hosted on Anthropic.

*Fix.* Drop the download call from the Foundry path and keep your own copy of each Skill's files, so the archive does not depend on retrieving them from Foundry.

*If you are reconsidering platforms.* Availability compares as follows:

| Platform | Agent Skills available through | Models |
| --- | --- | --- |
| Claude API | Messages API, Managed Agents | All |
| Claude Platform on AWS | Messages API, Managed Agents | All |
| Claude Models on Google Cloud (Anthropic managed) | Messages API, Managed Agents | All |
| Microsoft Foundry (hosted on Anthropic) | Messages API, without version download | All |

*Data-handling note.* Calls to `/v1/skills`, and `/v1/messages` requests carrying `skills`, are eligible for neither zero data retention (ZDR) nor HIPAA. Skill data follows Anthropic's standard retention policy.